A corporate development director worries that the target company's biggest customers could leave or block the deal once ownership changes. He asks in-house counsel what the contract review will look for. The diligence-issue-extraction skill in Anthropic's corporate-legal plugin checks each material contract it reads against a standard set of six concerns. It looks for change-of-control provisions, asking whether this deal triggers them and whether consent is required. It checks assignment restrictions, which decide whether the contract can move to the buyer, and exclusivity or non-compete clauses that would restrict the buyer's business. It also checks most-favored-nation (MFN) clauses that constrain pricing, termination rights that let the counterparty walk because of the deal, and unusual indemnities or liability exposure. His concern falls under the change-of-control and termination checks.